**Parser design question: in a Claude Tag rule event, can I always read an empty `methods` as "matches every method"?**

Not always. For a domain entry, empty `methods` normally means the entry matches all methods. The exception is an organization that uses a customer-managed encryption key, or that couldn't be checked for one. There, the Activity Feed's Claude Tag credential events and rule events leave out the details of the change, so fields such as `updated_fields`, `hosts`, and `methods` are empty whatever was edited.

The IDs survive in those events. Take `rule_id` for a domain entry or `credential_id` from a credential event, then read that object's current state. The Claude Tag API is a beta for Claude Enterprise organizations only.